**Q: Checklist for HIPAA readiness with Claude on Microsoft Foundry?**

Claude in Microsoft Foundry counts as an eligible service for HIPAA readiness, Anthropic's arrangement for organizations handling protected health information (PHI), when you have these in place:

1. A Business Associate Agreement (BAA) with Anthropic.
2. The HIPAA configuration enabled on the Azure subscription.
3. A BAA with Microsoft, for deployments hosted on Azure.

The first two items apply under both hosting options, Hosted on Azure and Hosted on Anthropic. The third is specific to deployments hosted on Azure, and it adds to the Anthropic BAA instead of replacing it. You request the HIPAA configuration through your Anthropic account team.